Grace, a release manager, hands multi-step jobs off to Claude Code sessions that run in the background. When one of those sessions picked up a job she had started earlier, it went through an approval step before continuing. She wondered whether something had gone wrong with the handoff.

This behavior was intentional. The job is a workflow that the background session carried over, and Claude Code 2.1.300, released October 14, 2026, changed how such a workflow resumes. Background sessions now resume a carried workflow through the Workflow tool's approval. Previously they ran it from the handoff file.

On 2.1.300 or later, Grace should expect a carried workflow to pass through the Workflow tool's approval when a background session resumes it, rather than being run straight from the handoff file.